A P&L of 40-50 line items, a cash flow statement of 30-40 and a balance sheet of 35-45 are the required depth for the Excel model delivered with an initiation report. The time span covers 3-5 historical years plus five forecast fiscal years, FY+1 through FY+5, and revenue is split three ways: by product, by geography and by channel. Anthropic's anthropics/financial-services repository lists these projection requirements in the Quality Control Checklist for Initiation Reports of its initiating-coverage skill.